`/v1/messages` is the endpoint to which the data handling status of fine-grained tool streaming applies on Claude Platform. Fine-grained tool streaming sends a tool's input to the client while Claude generates it, skipping server-side buffering and JSON validation. At this endpoint the feature carries two statuses. It is eligible for HIPAA readiness. It is also eligible for zero data retention (ZDR), although restrictions apply to Covered Models. No other endpoint is named as applicable for these terms.